An environment change in Claude Managed Agents (beta), such as removing entries from `allowed_hosts`, is not guaranteed to reach sessions already in progress. A session that is already running can keep the old limits until it ends. After you tighten an environment, start new sessions and stop the ones that were running before the change.